A whole word, a piece of a word, a single character, or a byte of Unicode text can each serve as one unit inside a language model. How many characters such a unit covers in Claude varies with the language and with the Claude model chosen. These smallest individual units of a language model are called tokens.